# Near the cap or rising fast: comparing two spend alerts

A Claude Enterprise administrator can build two different alerts from the Usage and Cost Analytics API and the Spend Limits API. They answer separate questions.

| | Near-cap alert | Rapid-change alert |
| --- | --- | --- |
| Question | Who will be blocked soon? | Whose spend jumped week over week? |
| Cost data | Month-to-date total per member | Daily rows for the trailing 2 weeks |
| Compared against | The member's effective cap | The member's own prior week |
| Example trigger | 80 percent of the cap | Three times the prior week |

The near-cap alert uses spend to shorten the list. It keeps the top spenders, or all members above a dollar threshold, and fetches their caps in batches. In the Python SDK:

```python
import anthropic

client = anthropic.Anthropic()

effective_limits = client.beta.organization.spend_limits.effective.list(
    user_ids=["user_01AbCdEfGh", "user_01JkLmNoPq"], limit=100
)

for effective_limit in effective_limits:
    scope = effective_limit.scope
    if scope.type == "user":
        amount = effective_limit.amount or "unlimited"
        print(f"{scope.user_id}: {effective_limit.period_to_date_spend} of {amount}")
```

The loop reads `scope.user_id` only for rows of type `"user"` and substitutes "unlimited" when the cap is null. A `"0"` cap counts as already at-limit. Flagged members can receive a higher cap through `POST /v1/organizations/spend_limits`, an approval of a pending increase request if one exists, or a message.

The rapid-change alert detects a jump without reading caps. It groups daily rows by `group.actor.user_id`, adds up the latest 7 days and the preceding 7, and flags members whose latest week exceeds the earlier one by the chosen multiple. Recent cost can still change, and the last day might be partial. The follow-up is a cap adjustment through the same `POST` endpoint or a conversation with the member.